**Making Agent Skills content recognizable to model and harness**

Once an Agent Skill's instructions enter a conversation, both the model and the agent's harness benefit from being able to recognize them. The model can separate them from everything else in the conversation, and the harness can find them when it compacts context by truncating or summarizing older messages. It also helps if the model learns which bundled files exist without those files being loaded up front. A dedicated activation tool gets all three results by placing its output in identifying tags like `<skill_content>`, a technique named structured wrapping.